**Troubleshooting: Claude Tag Create Bundle returns 400 or 403**

When `POST /v1/organizations/claude_tag/bundles` (the beta endpoint that creates a Claude Tag Bundle) fails, start with the response body. The endpoint's specific code is the value of `error.details.error_code`. The general HTTP errors of the Claude API can also occur.

**403 caused by the credential**

- `api_key_scope_missing`: the API key lacks the scope for this request. A change such as creating a Bundle needs `write:claude_tag`, and a read needs `read:claude_tag`.
- `organization_level_scoped_api_key_required`: the credential is something other than a scoped API key bound at the organization level. Send the request with a key of that kind.

**403 caused by the organization's settings**

- `claude_tag_writes_not_enabled`: the organization does not have changes through the Claude Tag API enabled.
- `compliance_configuration_restricted`: the compliance configuration of the organization prevents Claude Tag from storing anything new.
- `remote_sessions_not_enabled`: the organization does not have remote sessions enabled.

These three codes describe the organization, so adding a scope to the key does not address them.

**400 caused by customer-managed encryption keys**

Creating a Bundle is unsupported in two cases that involve customer-managed encryption keys (CMEK), and each has its own code:

- `cmek_operation_unsupported`: the organization uses customer-managed encryption keys.
- `cmek_not_ruled_out`: the organization may use customer-managed encryption keys.

Neither CMEK code points to a mistake in the request body, even though the status is 400. Editing `display_name` or the other body parameters does not address them.